**Q: My Python MCP server gets bearer tokens from clients. Where do I plug in my own check, and must I raise an exception to get a 401 sent?**

No exception is needed. With the Model Context Protocol (MCP) Python SDK, you subclass `TokenVerifier` and implement one async method:

```python
from mcp.server.auth.provider import AccessToken, TokenVerifier


class JWTTokenVerifier(TokenVerifier):
    async def verify_token(self, token: str) -> AccessToken | None:
        ...
```

The method receives the token as a string. When the token is valid, return an `AccessToken` that describes it. When it isn't, return `None`, and the client gets a `401` challenge. To put the verifier to work, pass an instance of it as the `token_verifier` argument of `MCPServer`, alongside the server's `auth` settings.